One capability per case is a design guideline from Claude Platform's eval health checklist that matters when diagnosis is the goal. A case requiring retrieval, reasoning and formatting together shows 0 as soon as any single one of them breaks, so the score hides which part failed. Such combined cases are fine for a headline number. When the user wants to learn why variants differ, the auditor flags them, since that question needs cases that isolate one capability each.